A new eligibility list file from Anthropic has a narrow job on Claude Platform: matching end customers (a company's own customers) that the company hasn't yet marked as eligible for zero data retention (ZDR). It has no effect on marks already stored in `policy_attestations` on user profiles. Those remain unchanged when Anthropic publishes a version, and equally when it retires one, so the company doesn't send them a second time.